**I'm new to using Claude in my advisory practice. I have a meeting coming up where I need to walk a client through changing strategies. Does the 55ip connector give me anything I can actually hand over?**

Yes. Preparing for a client conversation is one of the uses that the J.P. Morgan Asset Management (55ip) listing in the Claude marketplace suggests. An advisor can generate a personalized Tax Transition Proposal, which helps illustrate for the client the scenarios for moving existing holdings into a new investment strategy. The existing workflow then allows the advisor to create a PDF from the results. The connector's tools include `generate_proposal` and `generate_proposal_pdf`. The capability is for existing 55ip clients only.